Some jobs involve hundreds of documents or a long list of sources. For work of that size, Claude Managed Agents lets an agent spread the job over many agents and organize them into phases, with the whole thing carried out as a background run. That background execution is called a workflow run, and the capability that provides it is named dynamic workflows.